**Wanting control of the summary is no reason to compact on the client**

A team may plan to build its own summarizer because it wants file paths and open decisions retained in a long Claude Opus 5.5 session. Client-side rewriting of earlier turns is what costs reasoning under preserved thinking, the Claude API check that binds thinking blocks to the history before them. The preferred options run on the server: context editing, or server-side compaction. The team's summarization prompt can be passed to the latter through its `instructions` parameter.